"Never an unfiltered search" is the Claude for Manufacturing plugin's rule for reading from Infor M3. Each pull is narrowed by a date window and by facility and warehouse, the two dimensions by which the plugin says M3 scopes its data (Oracle NetSuite uses subsidiary and location instead). Company and division are taken from the signed-in user. The facility and warehouses to filter on are read from the plant profile, under the heading `### ERP scope`.